**Quick or full: the two setup paths of employment-legal compared**

The `cold-start-interview` skill sets up the `employment-legal` plugin from Anthropic's anthropics/claude-for-legal repository. It opens with a short preamble, which says the plugin is for people who handle hiring, terminations, investigations, leave, policies, worker classification and international expansion. Anyone working in another area is pointed to `/legal-builder-hub:related-skills-surfacer`. The preamble then asks the user to choose a quick or a full setup.

| | Quick path | Full path |
|---|---|---|
| Stated time | 2 minutes | 15 minutes |
| Questions | Only Part 0 (role, practice setting, integrations) and the jurisdictional footprint | The whole interview |
| Termination review | Working defaults for termination risk flags | The user's real review triggers and high-risk flags extracted from prior memos |
| Severance | A default severance posture | Offer-letter and severance templates |
| Handbook | Default handbook policies | State-specific handbook supplements |
| Other results | `[DEFAULT]` markers on everything not asked | Worker-classification defaults and leave-tracker integration |

Both paths collect the jurisdictional footprint, which is the list of states and countries that have employees. The skill treats that list as central, since in its words employment law is "jurisdictional down to the bone" and an answer that is right in Texas is wrong in California. The escalation table that the interview builds is meant to know which rules apply in which place.

The quick path can be upgraded later. The first command below runs the entire interview at any time, and the second repeats one part of it.

```
/employment-legal:cold-start-interview --full
/employment-legal:cold-start-interview --redo <section>
```